Creating a matter does not make it the active one in the regulatory-legal plugin of Anthropic's claude-for-legal repository. Claude is instructed to leave the active matter unchanged and ask the user whether to switch. By that point the intake interview is over and the new folder holds a `matter.md` built from a template, a `history.md` containing one "Opened" entry, and a `notes.md` with nothing in it yet. This sequence closes out the `new <slug>` subcommand of the `matter-workspace` skill, where the slug names the matter.